Suppose a teacher already has three leveled reading handouts and needs one more, such as a Level A-EL handout that matches the below-grade Level A version but adds a glossary box in English and Spanish. Restating the version rules is unnecessary, because they are already in the conversation, and a one-line follow-up prompt is enough. This works in Claude Cowork because Claude Opus 5.5 holds to the earlier rules as it builds the extra version.